**Q: I've built embedding search and BM25 search separately while following Building with the Claude API. Does the course ever put them together?**

Yes. The Claude Academy course Building with the Claude API joins them in its multi-index RAG (retrieval-augmented generation) pipeline, written in Python. Semantic search, which uses vector embeddings, lives in a class called `VectorIndex`. Lexical search, which uses BM25, lives in a class called `BM25Index`. The pipeline turns these two separate implementations into one hybrid search: a user's question goes to both indexes, and their results are merged into a single ranked list. The goal is to use the strengths of both approaches, so you don't have to pick one method and accept its limitations.